Three to four bullets is the allowance for a short or lower-priority meeting in a rep's weekly briefing. Full-depth research is reserved for high-priority accounts, where the markers are large size, an open opportunity or renewal risk. This way of scaling effort by priority is written into the research step of weekly-prep-brief, a skill in the partner-built Common Room plugin for Claude.